A parking-garage operator uses Claude Sonnet 5.6 to turn sensor faults into one-line maintenance tickets. The engineer wants faster tickets and tries every way of switching the model's reasoning off, but each attempt returns a 400 error.

Sonnet 5.6 supports only adaptive thinking, where Claude determines whether and how much to think. The same holds for Claude Fable 5.2, Fable 5.1, Fable 5, Mythos 5.2, Mythos 5.1, Mythos 5, Opus 5.6, and Opus 5.5. On these models, a Messages API request gets adaptive thinking either with no `thinking` field or with type `"adaptive"`. The types `"disabled"`, `"enabled"`, and `"between_tools"` are all rejected with a 400 error.

The control for cost or latency is effort, at `output_config.effort`. Lowering it scales down the whole response, thinking included:

```json
{
  "thinking": {"type": "adaptive"},
  "output_config": {"effort": "low"}
}
```